To gauge the robustness of a proposed sample size, investigators run their calculations across a suitable range of assumptions and present the results. They also discuss whether the planned enrollment has enough power for secondary endpoints and for exploratory work such as subgroup analyses or moderator analyses involving an interaction term, a topic cross-referenced to Section 9.4.9, Exploratory Analyses. Both requests close Section 9.2 (Sample Size Determination) of the protocol template in Anthropic's clinical-trial-protocol skill, found in anthropics/healthcare.